Hana manages servers at a university and has been asked where a department's containerized meeting recorder can run. The recorder is a Windows program with a window of its own, and the staff wonder whether they will see that window.

According to the Windows Meeting SDK reference in the partner-built Zoom plugin, both questions have short answers. Windows containers require a Windows-based Docker host, so a Zoom Meeting SDK app packaged this way has to run on a Windows machine. GUI applications, meaning programs with a graphical interface, are supported in these containers, but they won't display their UI.

Hana therefore sets aside a Windows-based Docker host for the image, which follows the reference's template built on `mcr.microsoft.com/windows/servercore:ltsc2022`. She tells the department that the recorder can run in the container but that nobody should expect its window to appear.